**Q: Hybrid search in the Claude Managed Agents + Atlas recipe: any MongoDB version requirement?**

MongoDB 8.0 or later. Hybrid search in the MongoDB Atlas cookbook for Claude Managed Agents combines vector and full-text results with reciprocal rank fusion (RRF), and it does so through MongoDB's native `$rankFusion` stage, which needs 8.0+. When the cookbook was published on June 22, 2026, it stated that every current Atlas cluster, including the free M0 tier, was on 8.0 or later, so the requirement held by default. A paid cluster is not needed to get the stage, since M0 runs the hybrid pattern along with vector search, full-text search and graph traversal.